Storage settings belong on the project, not the account, when a company that serves Claude through Amazon Bedrock onboards an end customer to Enterprise Frontier Safeguards (EFS). With three EFS customers, each isolated in a Bedrock project of their own, the company saves a bucket and key three times. Each time it needs the project's ID, the KMS key's ARN, the bucket's ARN and the bucket owner's account ID. The AWS CLI command that records them is `put-project-data-retention-storage`, called with the model provider `anthropic` and the destination `customer_managed`:

```bash
aws bedrock put-project-data-retention-storage \
  --project-identifier "$PROJECT_ID" \
  --model-provider anthropic \
  --storage-destination customer_managed \
  --storage-configuration "kmsKeyArn=<key ARN>,s3BucketArn=<bucket ARN>,s3BucketOwner=<ID of the account that owns the bucket>" \
  --region us-east-1
```